Sam's agent prompt has grown long because he pastes in every review procedure that his team keeps in its repository. If those procedures are skills under the repo's root `.claude/skills/`, a Claude Managed Agents agent needs only the standard toolset and a general-purpose prompt. Nothing in the definition references skills. In the Python SDK, with an `anthropic.Anthropic()` client:

```python
reviewer = client.beta.agents.create(
    name="cookbook_reviewer",
    model={"id": "claude-sonnet-5-5"},
    system="You review notebooks in the repository mounted under /workspace. "
           "When the repository provides a process for a task, follow it.",
    tools=[{"type": "agent_toolset_20260401"}],
    betas=["managed-agents-2026-04-01"],
)
```

The skills reach this `claude-sonnet-5-5` agent later, when a session mounts the repository as a `github_repository` resource and the harness injects each skill's name, description and path into the system prompt. Sam's session must use an Anthropic-hosted `anthropic_cloud` environment, the only type with repository skill discovery.